**Q: Surely streaming and server-side fallback are mutually exclusive on the Claude API? Once text has started arriving, I can't see how a different model could step in.**

They work together. Server-side fallback means that another model takes over a response on the server's side, and this can be combined with a streamed response. Your application can display text as it streams in, including in responses where the other model takes over along the way. Claude Platform's example "Streaming a response with server-side fallback" shows the combination with a sample and its result: it displays the text as it arrives and marks the point of the takeover.